A nightly job at a solar installer asks Claude to work through a large set of panel output files. One morning Wei finds that the response came back without a finished answer, and his log shows a `stop_reason` of `pause_turn`. His instinct is to throw the response away and start the analysis from scratch.

That response is what he needs to resume. His job uses code execution, the Messages API tool that lets Claude run its own Python in a container on Anthropic's side, and the API can pause a long-running turn. To carry on, Wei sends the response's content back as an assistant message, with the same tools, and Claude continues.

If his first request passed this list in Python as `tools=TOOLS`, the follow-up passes it as well:

```python
TOOLS = [{"type": "code_execution_20260120", "name": "code_execution"}]
```